**Placing a last-call message**

A last-call message tells the model in a Claude API agent loop that its next call is its final one before a cap on calls takes effect. It is positioned the same way as an elapsed-time clock, the note that shows the model how much time has passed. One option is to send it as a new message. The other is the in-message form, where it goes at the end of each of that turn's tool results.